Two different questions about installing a community skill are answered by two different parts of the Legal Builder Hub profile in Anthropic's claude-for-legal repository. Whether `/skills-qa` runs automatically before install, and whether the install scope is user or project, falls under skill install defaults. How hard `/skills-qa` flags problems on a candidate skill (lenient, middle or strict), and which failure-mode checks are switched on, falls under QA strictness.